**Q: How long does `/code-review ultra` take, and am I stuck staring at the terminal the whole time?**

Expect 5 to 15 minutes for a typical ultrareview, which is Claude Code's research-preview multi-agent review in the cloud. You aren't blocked while it works: the review runs as a background task, so you can continue in the same session or start other commands.

One case needs care. If you chose to have the findings posted to the pull request, keep the session open until the review finishes. Should the session end first, Claude Code posts nothing to the pull request.